**`--system-prompt-file` in Claude Code**

`--system-prompt-file` is an option added in version 1.0.55 of Claude Code, Anthropic's agentic coding tool for the terminal. It overrides the system prompt in print mode, the mode selected with `--print` or `-p`. Three version numbers later, Claude Code 1.0.58 added a separate capability, support for reading PDFs.

```
--system-prompt-file
```